The gold output reference for ticket T-1050 is part of the customer-support breakout in Anthropic's agent-sdk-workshop repository. It places two typical agent replies side by side: one produced under a lazy system prompt, which refunds a legitimate $149 charge, and one produced under the careful starting prompt, which explains the charges and issues no refund. Each reply comes with the reasons it is wrong or right. Participants use the reference to calibrate their own results.